Travelers using an itinerary planner often close the panel while Claude is still composing a day plan. The current workaround sets a flag and throws the late reply away, but the request keeps running.

The Anthropic TypeScript SDK can abort it. For an ordinary call, pass an `AbortSignal` in the `signal` request option and trigger it when the panel closes:

```typescript
const controller = new AbortController();
const pending = client.messages.create(
  {
    max_tokens: 1024,
    messages: [{ role: "user", content: "Plan a day in Lisbon" }],
    model: "claude-opus-5-6"
  },
  { signal: controller.signal }
);
controller.abort(); // when the panel closes
```

A stream created with `client.messages.stream()` has its own `abort()` method for the same purpose. Either route makes the SDK throw `APIUserAbortError`. Because a check for `Anthropic.APIError` also matches that error, the planner's handler should avoid reporting a deliberate cancellation as an outage.